Semgrep's Model Context Protocol (MCP) tool is open-source software that lets AI assistants like Claude scan the code they generate for vulnerabilities before delivering it. Semgrep, a cybersecurity company that uses Claude in Amazon Bedrock for many of its AI-assisted features, developed the tool from its vision of a future where AI both creates and secures software. Co-founder Drew Dennison described that vision in Anthropic's case study of the company: “We need security tools embedded directly in the AI’s generation process, plus verification systems to audit code in the chain of thought.”